**Textbook passage: effort, `max_tokens` and the prompt do different jobs**

Three controls in a Claude Messages API request influence how much output comes back, and they are easy to confuse.

The first is *effort*, set in `output_config.effort`. It lets a single model lean toward thoroughness or toward token efficiency, and it touches every output token: text, tool calls, function arguments, and any active thinking. Since it is not tied to thinking, it has an effect even when thinking is off, for instance by making tool calls fewer and terser at lower levels. Effort is a behavioral signal and not a strict budget. A low level reduces thinking, but a sufficiently difficult problem still gets some. Where a model has adaptive thinking, effort is the recommended way to set thinking depth.

The second is `max_tokens`, which does enforce a number. On Claude Fable 5.2 and Claude Mythos 5.2 it is a hard limit on thinking plus response text, and it should be large once effort reaches `high` or above. On Claude Opus 5.6, thinking draws on the same limit even if its content is never returned. That model's maximum is 128,000 tokens, which is also the value advised for agentic coding. Other Opus 5.6 work at `xhigh` or `max` should begin at 64,000, and limits of this size call for a streamed response. The Java and PHP SDKs spell the field `maxTokens`; C# and Go use `MaxTokens`.

The third is the prompt. On Claude Fable 5.2 and Claude Mythos 5.2, effort barely moves the length of the reply itself. A developer who wants two-sentence answers, or a warmer tone, asks for that in the prompt.